**Q: My understanding is that Claude for Manufacturing makes every number pulled from a quote request traceable to a page. Correct, and why be so strict?**

Correct. In the plugin's customer-inquiry-intake skill, every field extracted from a request for quotation (RFQ) carries which file and which page it came from. The estimator can then verify a value without re-reading the whole package. The field `field_sources` is required, and the consumer of the intake blocks on it.

The skill's stated reason is that provenance separates a useful extraction from one that has to be checked from scratch. An estimator who cannot trace one number will re-derive all of them, and the skill has then saved nobody anything.